Writing a `--transform` path, which filters or reshapes a response in the `ant` CLI, requires knowing the response's structure. Building a stdin document requires knowing the request's fields. Response schemas, request fields and the parameters specific to each endpoint are all described in one place, and no resource that `ant` exposes is missing from it. That place is the Claude API reference.